The targeting rule of `/math-proof:siege`, a skill in Anthropic's math-proof plugin, applies every round. It requires at least half of the judge's queries, rounded up, to attempt open questions that the run itself has flagged: those named in result files, OPEN claims in the ledger, and open gaps in the summary. Each such query names the question it attempts and has exactly this first line:

```
kind: attempt
```

An attempt query tries to settle its question by proving it, refuting it or reducing it to something strictly easier. Surveying the question, re-deriving known ground around it or polishing the document does not qualify.